`CLAUDE_CODE_ENABLE_FEEDBACK_SURVEY_FOR_OTEL=1` routes Claude Code's "How is Claude doing?" session quality survey to your own OpenTelemetry (OTEL) collector. Ratings go out solely as OTEL events to the collector you configured, and Anthropic receives no survey data in this mode. The variable has an effect only when `CLAUDE_CODE_DISABLE_NONESSENTIAL_TRAFFIC`, `DISABLE_TELEMETRY`, or `DO_NOT_TRACK` is set. Both `CLAUDE_CODE_DISABLE_FEEDBACK_SURVEY` and the organization product feedback policy take precedence over it.

```bash
export CLAUDE_CODE_ENABLE_FEEDBACK_SURVEY_FOR_OTEL=1
```